# Fixed Column List and Generated Column Names: A Comparison

Two things shape a flat table in the flattening guide of the instrument-data-to-allotrope skill (bio-research plugin, anthropics/knowledge-work-plugins), which converts hierarchical ASM JSON to CSV. One is a standard column set written out for each technique. The other is the Python function `flatten_asm`, which derives measurement column names from the input.

**The fixed list.** For qPCR, the standard set is `sample_id`, `target_name`, `well_position`, `ct_value`, `ct_mean`, `ct_sd`, `quantity`, `quantity_unit`, `amplification_efficiency`, `analyst`, `measurement_datetime` and `instrument_serial_number`.

**The generated names.** `flatten_asm` uses its technique argument to locate data. It fetches `f"{technique}-aggregate-document"`, then loops over the list stored under `f"{technique}-document"` within it. Both lookups use `.get()` with an empty default, so an absent key gives an empty result. Measurement columns come from the field keys:

```python
if isinstance(value, dict) and "value" in value:
    # Value datum pattern
    col = key.replace("-", "_")
    row[col] = value["value"]
    if "unit" in value:
        row[f"{col}_unit"] = value["unit"]
else:
    row[key.replace("-", "_")] = value
```

Under this "value datum pattern", a dict with a `value` key sends its value to a column whose hyphens have become underscores, and its unit, when present, to `{col}_unit`. Any other field is copied as is. A field named `sample-identifier` therefore emerges as `sample_identifier`, while the standard list uses `sample_id`.

**What the destination requires.** When the table is bound for a LIMS (laboratory information management system), the guide advises matching column names to the LIMS schema's field names and checking whether units belong in separate columns or inside the values. It also calls for ISO 8601 timestamps and for sample IDs that match existing LIMS sample identifiers.